**Layout of the example `STACK.md` in anthropics/oncall-kit**

The `STACK.md` file in the fictional run1-webshop example of anthropics/oncall-kit is organized around a single table with four columns: Capability, Bound to, Probe result and Notes. One row shows how they fit together:

```
| Capability | Bound to | Probe result | Notes |
|---|---|---|---|
| `logs` | the CloudWatch Logs connection | ✅ ran a test query | groups: /svc/checkout, /svc/webhook-relay |
```

After the table come two more headed parts of the file, first "Gaps" and then "Access posture".